Part of an agent's work may suit a cheaper model, yet changing the model partway through a Claude API session invalidates the prompt cache. The way around this is to leave the main loop on its original model and hand the sub-task to a second agent configured with the cheaper one. That second agent is a subagent, which Managed Agents expresses as an entry in the `multiagent` roster.